Deciding whether a code change needs a feature flag is one task that a Claude Code user can hand to a skill built for Unleash. The same skill creates flags under consistent names, puts code behind them, plans progressive rollouts, and clears out flags that have become stale. Its name is `featureops`, and it ships in the Unleash Feature Flags plugin listed in the Claude marketplace.